**Is there a Claude plugin for hooking an app up to QuickBooks?**

Yes. The Claude marketplace lists a plugin called Intuit Developer, which is meant for building QuickBooks integrations with the Intuit Developer Platform. Its listing names four areas of coverage: setting up workspaces and apps, managing sandboxes, browser OAuth, and generating verified QuickBooks API calls through the Intuit Developer Platform. The scope therefore runs from the first workspace and app setup through to producing the API calls that talk to QuickBooks.